When a team moves a Claude-powered app from an older model and prompt to a current one, and its main goal is spending less without giving up quality, it needs some way to tell whether a cheaper setup still performs as well. If the team has an eval that measures quality, the fitting method is the eval-driven cost-reduction search. That search accepts savings only at equal-or-better quality, so it cannot proceed when no eval exists.